**Q: We have a Windows machine that several people log into. If I grant srt read access to my profile, that only applies to my own sandbox sessions, right?**

It applies more widely than that. The profile read grant in the Windows alpha of the Anthropic Sandbox Runtime (srt) is neither per session nor per user. Once it is in place, any sandboxed session on the machine can read the granted directories of your profile, whatever that session's own configuration says.

On a machine with several users, a colleague's sandboxed session can therefore read those directories as well. This lasts until the grant is removed, which `profile forget` or `forgetWindowsProfileRead()` does.